Amara maintains a thin HTTP wrapper that her team at a property management company uses for agent calls. The wrapper forwards only headers on an approved list, and she is adding support for looking up what is attached to a session. She needs to know which Anthropic-specific headers to let through.

For List Session Resources (`GET /v1/sessions/{session_id}/resources`), a beta Managed Agents endpoint of the Claude API, there are three, all optional:

- `anthropic-version` is a string. The example requests send `2026-10-21`.
- `anthropic-beta` is an array of AnthropicBeta values. The example requests send `managed-agents-2026-04-01`.
- `anthropic-workspace-id` is a string. The example for Claude Platform on AWS sends it with the value of `$ANTHROPIC_AWS_WORKSPACE_ID`.

Amara adds all three names to her list and types `anthropic-beta` as an array.